A developer who wants the most capable Claude model, or who describes the goal as "the most powerful one", needs Claude Fable 5.2. On the Claude API that model is addressed as `claude-fable-5-2`. The same identifier answers a plain request for "fable" and the versioned request "fable 5.2", so naming the family and asking by capability both end at one model.